**Q: What number goes in `compaction.summary_triggers`? The model's full context window?**

Use 60% of the context window, not the whole thing. In self-hosted Claude Managed Agents, `compaction.summary_triggers` takes each model ID together with a token count, and that count should be 60% of the model's context window. As arithmetic, a window of 100,000 tokens would give 60,000. Work the figure out separately for every model ID that you list.

The setting matters when you upgrade from 0.17.0 or earlier and a model gateway, proxy, or inference provider in your path refuses compaction requests. In that situation, long sessions fail unless the triggers are configured.